Giving a whole team the same Claude Code plugin takes one step from you and two from each teammate. You install the plugin at project scope and commit the `.claude/settings.json` file. Every teammate then adds the marketplace and repeats your install command inside their own clone of the project. For a plugin named `formatter` from `my-marketplace`, that command uses `--scope project`:

```bash
claude plugin install formatter@my-marketplace --scope project
```